**Q: When someone turns on Auto mode in Claude Desktop on 3P, who decides whether an action is too risky, and does anything about the session get sent out for that?**

In Auto mode, a safety check reviews Claude's actions and blocks those it judges risky. Sessions ask your model provider for that review. In a deployment on Google Cloud's Agent Platform (formerly Vertex AI), that platform is the provider being asked.

Session details do go to the provider as part of this. Every request that asks for the review includes a description of the session, with details such as folder paths and a user name.